An academic principal investigator wants to trace the numbers in her protocol's statistics back to their origin, including the assumptions behind them.

With the clinical-trial-protocol skill from Anthropic's life-sciences repository, that origin is one file. If the sample size script succeeds, Claude is told to read `waypoints/02_sample_size_calculation.json`, the calculator's output, and extract these items:

- the endpoint type
- the sample size per arm, `n_per_arm`
- the total sample size, `n_total`
- all input assumptions: effect_size and std_dev, or p1/p2, along with alpha, power and dropout
- the adjusted sample size that accounts for dropout

Effect size and standard deviation are the inputs for a continuous endpoint such as a mean change. The proportions p1 (control) and p2 (treatment) are the inputs for a binary endpoint such as a response rate. These results are among the data that Claude uses when writing Sections 8-11.